**Design note: why the first MCP server for Claude is so small**

Anthropic's quickstart "Build your first MCP server for Claude" limits itself to about 50 lines of JavaScript. There is no build step, there is one tool named `roll_dice`, the process stays on the developer's machine, and the client is Claude Code, Anthropic's command-line coding tool. Authentication, hosting and real tools come later, since the intended reader is new to MCP servers and wants to see each piece working first.

The tool side of the design rests on three elements of the MCP TypeScript SDK, shown here in shortened form:

```js
import { McpServer } from '@modelcontextprotocol/sdk/server/mcp.js';
import { z } from 'zod';

function buildServer() {
  const server = new McpServer({ name: 'quickstart-server', version: '1.0.0' });
  server.registerTool(
    'roll_dice',
    {
      title: 'Roll dice',
      description: '...',
      inputSchema: { sides: z.number().int().min(2).max(100) },
    },
    async ({ sides }) => ({ content: [{ type: 'text', text: '...' }] }),
  );
  return server;
}
```

Identity belongs to `McpServer`, the object that speaks MCP. Whatever `name` and `version` it receives are shown to a connecting client.

Capability comes from `registerTool`. Its arguments are, in order, the tool name, the metadata object (`title`, `description`, `inputSchema`) and the handler.

Output is the handler's job. It executes when Claude calls the tool, and the `content` array that it returns, here a single text block, is the result that Claude reads.

The small server is meant to be understood line by line and then developed further. It can grow into the tools of the developer's own product, be wrapped in a plugin, or be hosted for people who use claude.ai.